**Picking a starting point for a solar quoting agent**

At a solar installation company, the request is for software that takes a homeowner's inquiry, decides for itself what to look up, works through several steps, and comes back with a draft quote. The lead developer is about to sketch a custom orchestration layer and pauses to ask what Claude Platform recommends.

What he is describing is an agent, and for an agent the default surface is Claude Managed Agents. A surface here means the part of Claude Platform that the product is built on, with the Messages API being another.

The default carries a condition. Managed Agents is not available on every platform through which Claude can be used, so he confirms that the company's platform offers it before committing to the design. He also notes in the plan that Managed Agents is in beta.